Two colleagues at a recruiting software company disagree about who should approve their Zoom integration. One wants a customer's administrator to switch it on for the whole company. The other wants each recruiter to connect on their own.

Their app is a Zoom General App, the modular app type on Zoom Marketplace, and it must use one of two OAuth types. The App Types reference in the partner-built Zoom plugin for Claude (in Anthropic's knowledge-work-plugins repository) describes them as follows:

| Type | Scopes | Authorization |
|---|---|---|
| Admin | Admin scopes (`*:admin`) | Entire account or specific users |
| User | User scopes | Only themselves (self-service) |

The first colleague is describing Admin, which can also be authorized for specific users instead of everyone. The second is describing User, under which a recruiter authorizes only their own access. The reference says to choose one, so the team has to decide.